When a user mentions Functionize or the Functionize agent session, one skill's description calls for it to be activated. That skill exists for operating and referencing Functionize Agentic Studio, a test platform, along with the platform's conversational agent session. It is named `functionize`, and it comes with Functionize MCP, a plugin listed in the Claude marketplace on claude.com.